**Decision guide: which Eclipse JDT.LS installation route fits your system?**

Anthropic's jdtls-lsp plugin for Claude Code relies on Eclipse JDT.LS, a Java language server, and it handles files ending in `.java`. The plugin's README documents three ways to get the server, and the operating system points to the one to use.

**Are you on macOS?** Use Homebrew, the package manager that the README names for that system:

```bash
brew install jdtls
```

**Are you on Arch Linux?** Install the package from the AUR, the Arch User Repository, with `yay`:

```bash
yay -S jdtls
```

**Are you on a different Linux distribution?** No package command is given for other distributions, and manual installation is required. That route has three parts. You fetch the server from the Eclipse JDT.LS releases at https://download.eclipse.org/jdtls/snapshots/. You unpack it into a directory, for example `~/.local/share/jdtls`. You then write a wrapper script called `jdtls` and put it in your PATH.

The routes differ in how much work falls to you. The Homebrew and AUR routes are each a single command, and both use the package name `jdtls`. The manual route leaves the download, the extraction and the wrapper script in your hands.